The optional `ttl` key of a `cache_control` marker sets how long a Claude API prompt cache entry lasts. TTL stands for time to live. With the key omitted, the entry gets the default of 5 minutes:

```json
"cache_control": {"type": "ephemeral"}
```

With the value `"1h"`, the entry lasts one hour:

```json
"cache_control": {"type": "ephemeral", "ttl": "1h"}
```

Both forms use the same `"ephemeral"` type, so the `ttl` key is the only difference between them.